**Q: My laptop already has workload-identity auth for the SDK. Am I right that Agent Battle's `/cwc-setup` will go ahead without an API key exported?**

Yes. In the Agent Battle workshop (anthropics/cwc-workshops), `ANTHROPIC_API_KEY` is your own key from console.anthropic.com, and it is optional when the environment has SDK OAuth or workload-identity auth.

Two other variables are required. The `/cwc-setup` Claude Code command tells Claude to check them first and not to proceed until both are set: `PARTICIPANT`, which is any unique name you pick, and `MINECRAFT_EULA`. The check looks like this:

```bash
for v in PARTICIPANT MINECRAFT_EULA; do
  if [ -z "${!v:-}" ]; then echo "MISSING: $v"; else echo "OK: $v"; fi
done
```

When either one prints `MISSING`, Claude is instructed to stop and tell you what to export.